**Q: Our chat UI sometimes shows a blank bubble from `claude-opus-5-6`. I assumed `end_turn` guarantees some text. Wrong?**

That assumption doesn't hold. A Claude Messages API response can have `stop_reason: "end_turn"` and still be empty: exactly 2–3 tokens with no content. This typically happens when Claude determines that the assistant turn is already complete, particularly after tool results.

Detect it in Python by checking both conditions:

```python
if response.stop_reason == "end_turn" and not response.content:
    print("Empty response")
```

There are two common causes. One is a text block added immediately after a `tool_result`. The other is sending Claude's completed response back without adding anything new.